**Q: I've done plenty of OAuth work. My guess is that the chatbot example in the Zoom plugin authenticates with just the client ID and secret, using client credentials. Correct?**

Correct. In the chatbot example of the partner-built Zoom plugin for Claude (anthropics/knowledge-work-plugins), `getChatbotToken()` in `utils/auth.js` uses the OAuth client_credentials flow. It base64-encodes the client ID and client secret joined by a colon, sends that value in an `Authorization: Basic` header, and POSTs a form-encoded `grant_type=client_credentials` to https://zoom.us/oauth/token. The function then returns `access_token` from the JSON response.

```javascript
const credentials = Buffer.from(
  `${process.env.ZOOM_CLIENT_ID}:${process.env.ZOOM_CLIENT_SECRET}`
).toString('base64');

const response = await fetch('https://zoom.us/oauth/token', {
  method: 'POST',
  headers: {
    'Authorization': `Basic ${credentials}`,
    'Content-Type': 'application/x-www-form-urlencoded',
  },
  body: 'grant_type=client_credentials'
});
```